Only two failures turned up among the cases reserved for study when a pharmacy-inventory assistant built on Claude ran its first eval. Two is too few to reveal what is going wrong, and the developer is tempted to pull in the ugliest cases from elsewhere.

In eval hill-climbing, the train set is the group of cases whose transcripts the analyzer reads each round in order to propose changes. It needs enough failures to show a pattern, somewhere from a handful to a couple dozen. The way to get them is to make the randomly drawn train set big enough. Hand-picking the worst cases is ruled out, because it leaves the analyzer tuning for pathological examples. Once a larger random train set exists, the analyzer is still free to concentrate on the failures inside it.